**Q: New to Kubernetes here. What Secret name and key does a Claude Enterprise MCP tunnel use for its connect token, and how do I know it worked?**

The Secret is `tunnel-connect`, the name given in `tunnel.connectTokenSecret` in the Helm `values.yaml`, and its key is `connect-token`. It lives in a dedicated namespace. Run these commands in bash or zsh, and paste the token from your Owner when prompted:

```bash
kubectl create namespace mcp-tunnel
(
  printf 'Connect token: '; read -rs TOKEN; echo
  [ -n "$TOKEN" ] && printf %s "$TOKEN" |
    kubectl -n mcp-tunnel create secret generic tunnel-connect \
      --from-file=connect-token=/dev/stdin
)
```

Success looks like `secret/tunnel-connect created`. If you chose another install name, use it wherever `mcp-tunnel` appears. Guard the token, because any tunnel client that connects with it can receive any request for the tunnel.